Farida wants to improve how the Model Context Protocol (MCP) community runs part of its own work, with no change to the protocol's behavior. She assumes her idea must wait for the next March or September specification date to take effect, or else that it can be reviewed at any time of year.

Her proposal would be a Process SEP, one of the types of proposal that MCP's Core Maintainers review. The Core Maintainer review window, which opens 6 months before a release and closes at soft freeze 2.5 months before it, applies to all SEP types, hers included.

Taking effect is a separate matter. Process and Informational SEPs come into force once they are accepted and implemented, independently of when the specification is published. MCP extensions are handled differently again: they follow their own publication lifecycle.